Up to 15 minutes can pass before a policy edit takes hold when Google Cloud admins open the way for Anthropic's verifier service account. If you're linking a project in the Verification Portal for Claude Platform and the command still refuses the role grant right after their edit, that delay may be the reason. The policy involved restricts IAM grants to the organization's own members and is known as a domain-restricted sharing policy.